Before deploying a shopping or merchant agent forked from the open-source Claude for commerce blueprint, you need to find the place where your path chooses its platform and confirm the model ID format that it expects. This matters, for example, when you point the Messages API or Claude Agent SDK runtime at Claude Models on Google Cloud (Google managed) instead of the Claude API. Both details are recorded path by path in the repository's deployment guide.